# Design note: cleaning up what an agent creates

An agent on the TypeScript Agent SDK can leave three kinds of things behind: worktrees, scheduled jobs and tasks. Each is removed differently.

| Created thing | Removed by | Input |
| - | - | - |
| Git worktree | `ExitWorktree` | `{ action: "remove" }` |
| Cron job | `CronDelete` | `{ id: "<job-id>" }` |
| Task | `TaskUpdate` | `{ taskId: "<task-id>", status: "deleted" }` |

**Worktrees.** `EnterWorktree` creates and enters a temporary git worktree for isolated work, unless `path` points it at an existing one (`path` and `name` are mutually exclusive). `ExitWorktree` acts on the current worktree and goes back to the original working directory. Its mandatory `action` decides the outcome: `"remove"` deletes worktree and branch, and `"keep"` leaves both on disk. Uncommitted files or unmerged commits make `discard_changes: true` a requirement for removal.

**Cron jobs.** `CronCreate` runs a `prompt` on a 5-field `cron` schedule in local time, and jobs are scoped to the session by default. A one-time check should use `recurring: false`, which fires once at the next match. To cancel a job, pass `CronDelete` the ID that `CronCreate` returned.

**Tasks.** Deletion goes through the tool that patches a task. `TaskUpdate` requires `taskId`, and its `status` takes `"deleted"` alongside `"pending"`, `"in_progress"` and `"completed"`. The remaining optional fields are `subject`, `description`, `activeForm`, `addBlocks`, `addBlockedBy`, `owner` and `metadata`. From SDK v0.3.268 (Claude Code v2.1.268), this tool is present by default only on Claude Opus 4.7, Claude Sonnet 4.6, Claude Haiku 4.5 and earlier models, and other models need an opt-in.